A newsroom's research tool is moving to a new agent setup. The developer wants to retire the old one tonight, but reporters still have long investigations running on it, and those must not be cut off.

Claude Managed Agents has two ways to retire an environment, the named configuration that sessions (running agent conversations) refer to. Archiving makes the environment read-only while existing sessions continue, which suits the newsroom. Deleting is possible only if no sessions reference the environment, so it is not available while the reporters' sessions still point to it. In the Claude PHP SDK both calls are under `beta`:

```php
// Read-only, existing sessions continue
$client->beta->environments->archive($environment->id);

// Only if no sessions reference it
$client->beta->environments->delete($environment->id);
```

For tonight's switch, the developer calls `archive` on the old environment's ID.